**Troubleshooting: access and visibility of Claude API environments (beta)**

These entries cover environments created with `POST /v1/environments`. The first three apply to `cloud` environments whose `networking` has `"type": "limited"`, the policy under which outbound access is controlled by three fields.

**The container cannot reach a service.** Check `allowed_hosts`. This array of strings names the domains that the container is able to reach, so the domain of the service belongs in it.

**The agent's MCP servers are out of reach.** An agent can have MCP server endpoints configured on it, and a limited network does not open them automatically, because `allow_mcp_servers` is `false` by default. Set it to `true` to permit outbound access to those endpoints in addition to whatever `allowed_hosts` lists.

**The config lists `packages` under a limited network.** Look for `allow_package_managers`. At creation its default is `false`, and it must be `true` whenever `packages` are specified. Turning it on permits outbound access to public package registries such as PyPI and npm, beyond the entries in `allowed_hosts`.

A `networking` value that addresses all three cases:

```json
{
  "type": "limited",
  "allowed_hosts": ["api.example.com"],
  "allow_mcp_servers": true,
  "allow_package_managers": true
}
```

**The request is rejected when `scope` is `"account"`.** The `scope` parameter decides who can see the environment. With `"organization"` all accounts can see it, and with `"account"` only the owning account can. An API organization supports `"organization"` alone and has `"account"` rejected, so send `"organization"` there. If `scope` is left out, the default is chosen according to the type of organization.